A parent-level Compliance API key that was made from a child organization can be viewed, disabled or deleted by a parent owner or admin after the company enrolls in Claude centralized management, which is in beta on Enterprise plans. New parent-level keys can be created from admin.claude.com as well, while each child organization keeps the ability to create keys for itself. The console page for this parent-level work is API keys.